**Choosing between a full pipeline and building blocks for single-cell QC**

Only a user's specific custom requirements, or an explicit request for non-standard filtering logic, should move Claude away from the complete pipeline script `scripts/qc_analysis.py` (Approach 1). In those cases it can assemble a workflow from the functions in `scripts/qc_core.py` and `scripts/qc_plotting.py` (Approach 2). This default comes from single-cell-rna-qc, the skill for quality control of single-cell RNA-seq data in the Bio-Research plugin of Anthropic's anthropics/knowledge-work-plugins repository.